`key` and `scope` are the required `auth` fields of a `gcp_service_account_key` Bundle credential in the Claude Tag API (beta, Claude Enterprise organizations only). `key` is secret and holds the text of a Google Cloud service account's JSON key file as a string. `scope` holds one or more OAuth scopes separated by spaces, for example `https://www.googleapis.com/auth/devstorage.read_only`.